**Getting asked before Claude messages sessions on other computers**

Someone who runs Claude Code on several machines may want a prompt before Claude sends a message to a session on a different computer. If the prompt gets in the way, it can be stopped for the current session. Both the `/config` option and that per-session stop arrived on January 6, 2027, in Claude Code 2.1.361. The setting behind the prompt is called `isolatePeerMachines`.